A script that uses the Claude Tag API (beta, Claude Enterprise organizations only) cannot delete a Bundle, meaning a named set of access that Claude uses in Slack. Deletion is possible in one place only. Two roles, organization owners and Claude Tag admins, can create a Bundle there, and they go back to the same place to delete one: claude.ai.